**Q: I'm on the 2.x line of the Anthropic Java SDK and just noticed a 3.0.0. Why the major version jump? Is there something breaking in it?**

A: Yes. Version 3.0.0 of the Anthropic Java SDK (anthropic-sdk-java), released on 2026-10-21, added support for the new API version `2026-10-21`, and that addition was the one item marked as a breaking change. Plan for it when you move up from a 2.x release such as 2.75.0.

The release contained one other feature, which concerned spend limits. The operation that lists spend limits gained a `workspace_id` filter and a new scope type, `usage_tier`.